**Our team lives on Google Cloud and I'd like Claude Code Action to go through Vertex AI. What does the login step look like, and which secrets does it read?**

The Claude Code Action example workflow for GCP Vertex AI with OIDC (OpenID Connect) authenticates with `google-github-actions/auth@v2`. That step reads two secrets: `GCP_WORKLOAD_IDENTITY_PROVIDER` goes to the `workload_identity_provider` input, and `GCP_SERVICE_ACCOUNT` goes to `service_account`.

```yaml
- name: Authenticate to Google Cloud
  uses: google-github-actions/auth@v2
  with:
    workload_identity_provider: ${{ secrets.GCP_WORKLOAD_IDENTITY_PROVIDER }}
    service_account: ${{ secrets.GCP_SERVICE_ACCOUNT }}
```

Google Cloud authentication happens first in the example. Afterward, the workflow runs `anthropics/claude-code-action@v1` with `use_vertex: "true"` so that the action uses Vertex AI.